A code reviewer at a voice assistant startup finds an odd number in a pull request that streams speech into a meeting. The loop pauses 6667 microseconds each time, and he wants to know where that figure comes from.

It comes from the virtual microphone example in the Zoom plugin for Claude (anthropics/knowledge-work-plugins), written for the Zoom Windows Meeting SDK. That example sends audio at a 48000 Hz sample rate in 640-byte chunks and bases its timing on those two values:

```cpp
const int sampleRate = 48000;  // 48kHz
const size_t chunkSize = 640;  // Send in 640-byte chunks

std::this_thread::sleep_for(std::chrono::microseconds(6667));
```

A 16-bit sample occupies 2 bytes. Dividing 640 bytes by 2 and then by 48000 Hz gives about 6.67 ms, which the sleep between chunks expresses as 6667 microseconds.